Fine-tuning changes the Claude model itself. You retrain it on a custom dataset curated around your legal summarization needs, and the retraining adjusts its weights and parameters. The intended result is a model that fits the specific requirements of your legal domain and writes summaries that meet your own standards. It counts as an advanced technique, one that goes beyond standard prompt engineering, and at present you can use it only through Amazon Bedrock.